A computer science student, Jun, tries to dismiss a Claude Code message about classifier charges by hitting Esc. His command never runs, and the same message returns the next time Claude attempts something. He assumed that cancelling had switched the behavior off.

The message is the auto mode notice that the session "isn't eligible," which appears when the server's checks aren't reaching the session and Claude Code makes its own classifier requests. Pressing **Esc** or **Ctrl+C** there cancels only the current work: the paused action doesn't run and the current turn stops. The session stays in auto mode, so the notice appears again before the next checked action.

If Jun wants to stop using auto mode altogether, he answers the notice first and then switches permission modes with `Shift+Tab`. Pressing **Enter** is the answer that continues in auto mode.